**Inputs for /grant-reporting**

The `/grant-reporting` skill in Claude for Nonprofits, which runs in Claude Cowork, drafts a report to a funder and needs four things from the user:

- the funder's report form or template
- the award letter or grant agreement
- the outcomes for the reporting period
- spending by budget line

Claude compares the outcomes with each goal in the award letter and the spending with each budget line, and it arranges the draft according to the funder's form.